**Which Claude Science credentials can be re-entered in Claude**

Whether a plugin lists the site decides if an old key from the Claude Science app can be restored. For a listed site, save the API key again in Claude (Team and Enterprise need the admin to enable this), and note that the key goes unused as long as that site sits in your allowed websites. For an unlisted site, or for a password, Claude has no place to save it yet, so signing in is the alternative where the service offers it. Neither kind of credential migrates from the app.